**400 error from `include_inherited=all`**

*Workspace rate limits list, Claude Admin API. `?include_inherited=all` gives a 400. Why?*

The parameter is a boolean, and the Rate Limits API answers any non-boolean value with a 400 error. Send `include_inherited=true` to `/v1/organizations/workspaces/{workspace_id}/rate_limits` when you want the values the workspace inherits from the organization alongside its own overrides. The parameter is optional and defaults to `false`, so leaving it off returns overrides only. In the Python SDK, pass a real boolean:

```python
client = anthropic.Anthropic()

rate_limits = client.organization.workspaces.rate_limits.list(
    "wrkspc_01JwQvzr7rXLA5AGx3HKfFUJ",
    include_inherited=True,
)
```

The request needs Admin API credentials; a key scoped to a single workspace doesn't work.